**Effort levels need testing per use case**

Claude's `effort` parameter trades response thoroughness against token efficiency, but its levels do not have one fixed impact. How much a given level changes results depends on the type of task. For that reason, a developer using the Claude API should evaluate performance on the application's own use cases before deployment, instead of assuming that a level which suited one workload will suit another.